A warehouse picking assistant answers questions cheerfully but claims it has no way to check stock levels. Its stock tools come from an MCP server on the company network, and that server was unreachable this morning.

A session in self-hosted Claude Managed Agents carries on without the tools of an MCP server that it can't reach. To get them back:

1. Correct the connection or authentication failure. When the MCP server is inside your network, check that your server is allowed to reach a private address.
2. Send the session a message, because most failed connections are retried on each turn.
3. Start a new session if the tools still don't appear, since some failures are never retried.

If the failure was a `401` error, give the new session a vault that holds the MCP server's credential.